**Q: In srt's network request rules, if a host is in `allowWrite`, plain GETs to it are allowed too without an `allowRead` entry. Do I have that right?**

You do. Anthropic Sandbox Runtime (srt) has rules on requests, named and written like its filesystem lists: `network.allowRead`, `allowWrite`, `askRead`, `askWrite`, `denyRead` and `denyWrite`. A read is a `GET` or `HEAD` request with no body, and anything else is a write, so a `GET` that carries a body counts as a write.

Because a write gets an answer too, the lists overlap in fixed directions: `allowWrite` covers reads, while `askRead` and `denyRead` cover writes.